Hard isolation between the tenants of an application that uploads files for Claude comes from a one-workspace-per-tenant design, since the Files API separates files at the workspace level. Capacity planning for that design starts from the default limit of 1,000 workspaces per organization. Going beyond that number means asking the account team.